**Q: After I delete something with the TypeScript SDK, I log the `id` from the response. A teammate says that's deprecated now. What should I be reading?**

Your teammate is right for a growing set of delete responses. Read the field named after the resource, such as `skill_id` or `message_batch_id`, instead of the generic `id`.

The Anthropic TypeScript SDK introduced this in stages. Version 1.21.0 (2026-12-14) added `skill_id`, `message_batch_id` and similar fields to delete responses and deprecated their `id`. Version 1.23.0 (2026-12-18) did the same for Claude Tag delete responses, and version 1.24.0 (2026-12-21) extended resource-named ID fields to more delete responses. Whether a given response has its named field therefore depends on which of these versions you run.